Kenji, a student building a video-filter project for Zoom on Windows, needs to know how much memory one picture takes before he allocates buffers. He first assumed three equal blocks, one per channel.

The Zoom Video SDK takes custom video as YUV420 (I420), a planar format, and the Zoom plugin's Send Raw Video example (anthropics/knowledge-work-plugins) sizes its planes unequally. The Y plane, which carries brightness, holds width × height bytes. The U and V planes, which carry color, each hold a quarter of that. A whole frame is therefore the Y plane plus two quarter-size planes:

```cpp
size_t ySize = width * height;
size_t uvSize = ySize / 4;
size_t frameSize = ySize + uvSize * 2;
```

At 1280 × 720, Kenji's Y buffer is 921,600 bytes, U and V are 230,400 bytes each, and a frame totals 1,382,400 bytes.